**Q: No customer-exclusive option is showing up for me in Connect storage. Can I just finish the dialog anyway?**

Cancel it instead. Without the checkbox **Use this storage destination exclusively for one of your customers**, the customer's Enterprise Frontier Safeguards (EFS) bucket should be registered through the Admin API rather than the Claude Console. Call `POST /v1/organizations/external_storage` and set `user_profile_id` to the customer's user profile ID. Finishing without the profile is the thing to avoid: it can't be added later, and other customers' data can end up in a bucket that lacks it.